# Deployment checklist: read the runner's startup log before trusting your hooks

Use this check after deploying a Claude Code self-hosted runner on v2.1.280 or later. The runner executes cloud sessions on your infrastructure (self-hosted environments are in public beta on Team and Enterprise plans) and fixes git settings for its `checkout` and `post-session` lifecycle hooks.

**Find the summary line.** At startup the runner prints a line beginning `[runner:git] lifecycle hooks:`. Four things appear on it: the hooks path, the allowed protocols, the gpg programs and the signing mode that git in your hooks will use.

**Confirm the protocols fit your remotes.** With nothing set in the runner's environment, `GIT_ALLOW_PROTOCOL` is `https:http:ssh`. A hook that clones from a local path or uses a `file://` URL stops with `fatal: transport 'file' not allowed`, and a `git://` URL gives `fatal: transport 'git' not allowed`. Fetches and pushes fail the same way.

**Expect runner-chosen gpg paths.** The runner supplies `gpg.program`, `gpg.openpgp.program`, `gpg.x509.program` and `gpg.ssh.program` itself, so values in a git configuration file won't be used. It also empties `core.fsmonitor`, which stops git from launching a file system monitor that a configuration file names.

**Look for `[runner:warn]` if you exported overrides.** To replace one of the runner's values, you export a key/value pair for the same key in the runner's environment, count from `0`, and give the total in `GIT_CONFIG_COUNT`. The following set is broken:

```bash
export GIT_CONFIG_COUNT=2
export GIT_CONFIG_KEY_0=core.hooksPath
export GIT_CONFIG_VALUE_0=/etc/claude/git-hooks
```

The count promises two pairs, but pair `1` is absent. The runner then ignores every pair you supplied, including the valid one, and logs a warning at startup. Setting `GIT_CONFIG_COUNT=1` corrects it.